**`path` in an `input_transformations` entry**

`path` locates a thinking block in your request, as in `messages.1.content.0`. In the Claude API's `input_transformations` array (beta header `thinking-binding-controls-2026-08-01`), it is always the block's place as you sent it, with every message counted separately. The position in the 400 error "The block is bound to a different conversation" offers no such guarantee. That error counts a `role: "system"` message, or a second message of the same role in a row, as part of the message before it.